Sprint planning at a board game publisher has one vague ticket: "let Claude edit the rulebook files." The lead engineer needs to split it into work that can be assigned.

The text editor tool on the Claude API fits, with type `text_editor_20250728` for Claude 4 and later models. Claude requests file operations and the publisher's code runs them, so implementing it takes four steps:

1. **Initialize the editor implementation.** Write helpers that read, write and modify files, and consider backups.
2. **Handle editor tool calls.** Write a function that acts on the command type: `view`, `str_replace`, `create` or `insert`.
3. **Implement security measures.** Validate paths, back up before changes, handle errors gracefully and check permissions.
4. **Process Claude's responses.** Extract each `tool_use` block (Claude's request to run the tool), handle it, and return a `tool_result`.

No ticket is needed for an input schema, since it is built into the model.